Checking a draft before it ships can involve comparing it with the brand voice, the style guide and the messaging pillars that the user's brand follows. Claude's Marketing plugin does this with a review that flags deviations according to their severity and supplies specific before/after fixes. The command that runs the review is `/brand-review`.